At a genealogy service, Claude cleans up uploaded family-tree exports. Some fixes are short Python scripts that merge duplicate ancestors, and others are shell commands that rename and sort files. The developer's first plan was to copy whatever Claude writes and run it on the same machine that serves the website, and a colleague asked where those commands would really be running.

Claude Platform has a code execution tool for this case. It runs both Python and Bash, and either kind of code executes inside a sandboxed container. The merge script and the rename commands therefore run in that sandbox, away from the web server. If the same request also carries the `_20260209` or later versions of web search or web fetch, the included code execution tool must be `code_execution_20260120` or later, because the API rejects older code execution versions alongside those web tool versions.